**Why a tunnel's name can come back null**

A null name in a Claude API response describing an MCP (Model Context Protocol) tunnel does not prove that nobody named the tunnel. Null covers both a name that is not set and a name that is being withheld. When a value is present, it is a readable label of between 1 and 255 characters. The field is `display_name` on the `BetaTunnel` object in the research-preview Tunnels API, which needs `anthropic-beta: mcp-tunnels-2026-06-22` and can change with no deprecation period.